To tell whether an agent is still grading essays, a developer at an online school keeps a timer: if nothing has come back in two minutes, the teacher's screen says "probably finished". The guess is often wrong, and teachers can't see how far the grading has gone.

A session in Claude Managed Agents (beta) reports on itself, so the timer can go. The application receives three groups of events from the session: session events, span events and agent events. Together they report the session's state and the agent's progress. For example, `session.status_idle` means that the agent has stopped and is waiting for input, `session.error` reports an error, and `agent.message` carries the agent's response text. The school's backend reads these from the session event stream and updates the teacher's screen from what the session says.